**How quickly does an effort change land? I'm on Claude Opus 5.5 with an API key and it seemed to wait until the turn ended.**

That wait is expected for your setup. In the TypeScript Agent SDK, changing `effortLevel` with the `Query` method `applyFlagSettings()` applies by the next turn. In general, the level applies from Claude Code's next call to the model. Where changing effort keeps the prompt cache, as on Claude Opus 5.5 with an API key or a Claude subscription, expect it on the next turn instead.

```typescript
const q = query({ prompt: messageStream });
await q.applyFlagSettings({ effortLevel: "xhigh" });
```

The key accepts an effort level name, and the method works only in streaming input mode.